The database table for client screening at a solar-proposal generator has a single column: `passed`, true or false. The installers in it were screened with rules that Anthropic signed off on in writing, to see who may have no-retention service.

One boolean is too little. When a platform on Claude Platform checks its customers ("end customers") for zero data retention (ZDR) against eligibility criteria that Anthropic approved in writing, it records three things: the criteria, the date and the result. The table needs columns for the first two as well.

Marking comes after the user profiles are created. For each installer that met the approved criteria, the developer sets the type to `policy`. Installers that didn't meet them get a second look against Anthropic's eligibility list. On either route, an installer must have a direct agreement with the platform to be eligible.